**I've been assuming that animating a `Raster` means rerunning my whole `ui.render` hook for every frame. Is there something lighter?**

There is: `$.ui.blit`. When a Claude Code mod's `Raster`, the terminal's grid of colored cells, is already on screen, `$.ui.blit` repaints that one element without running your `ui.render` hook again.

Pass the pane's `id` as `requestId`, the `Raster`'s `key`, the same size it was drawn with, and the new cells. For a three by two grid with the key `grid` in a pane opened as `heat`:

```javascript
function cellsOf(rows) {
  const numbers = rows.flat().flatMap(([char, color]) => [char.codePointAt(0), color, 0x01000000])
  return new Uint8Array(Uint32Array.from(numbers).buffer).toBase64()
}

$.ui.blit({ requestId: 'heat', key: 'grid', columns: 3, rows: 2, cells: cellsOf(newRows) })
```

`newRows` holds the next frame's rows of `[character, color]` pairs, and `cellsOf` packs them into the base64 string.